**User mods and managed MCP server connections**

A user's mod, meaning a user-installed plugin that runs code inside Claude Code, can keep a managed MCP server from connecting on Claude Code v2.1.323 or later. In that user's session, `/mcp` lists the server as held by the mod. An administrator prevents this by stopping user-installed mods from loading, which is done with the `allowManagedModsOnly` option in managed settings.